Anthropic's walkthrough for Okta with Claude API Workload Identity Federation is a single possible configuration, and a production deployment should be checked against the organization's security requirements rather than copied as is. One setting deserves attention in that review, because getting the example to run may involve disabling it on the Okta application. It is the Demonstrating Proof of Possession requirement, abbreviated DPoP.